**Q: I've already got Claude Code running in one worktree. How do I get a second isolated session next to it? Also, I'm terrible at naming things, so is the name required?**

Open another terminal and run the same command with a different name. If your first session started with `claude --worktree feature-auth`, the second could be:

```bash
claude --worktree fix-login
```

Each name gets its own git worktree, a separate working directory with its own files and branch, so the two sessions edit separate copies.

The name is optional. Run `claude --worktree` without one and Claude generates a name for you, something like `bright-running-fox`.